**Should a new custom-tool agent start with a hand-written loop?**

*My habit has always been to write the tool loop myself on the Claude Messages API, since that feels like the serious approach. Still the right default?*

The default is the other way around. For any custom-tool agent on the Messages API, start with the SDK tool runner, a beta helper that calls Claude, executes your tools and returns their results until Claude stops calling tools. It is recommended over the manual agentic loop, where you write those steps yourself.

Choose the manual loop when the agent needs human-in-the-loop approval, custom logging or conditional execution of tools. Async tools, which answer a slow call right away with `status: "running"`, also require your own loop. An agent with none of these needs belongs on the runner.